Getting a summary of recent iMessages, and help working out which of them matter most, is a request a user can make of Claude on macOS. Claude can answer it once it has access to the Messages app, and that access comes from Read and Send iMessages, an extension offered in the Claude marketplace on claude.com.